"Top 10 Technology Stocks to Buy in 2023 According to Ray Dalio" is the retrieved article that anchors the sample answer in the Claude Cookbook tutorial "How to build a RAG system using Claude and MongoDB" (March 6, 2024), whose Python code calls `claude-opus-5-5`. Asked for the best tech stock to invest in, Claude opens by saying that its answer is based on the article titles and descriptions provided. It then names this article as its basis for picking Alibaba Group Holding Limited. The same title appears first in the printed list of articles retrieved from MongoDB.